**Separating writing from rule-following**

Producing new content while obeying a list of constraints asks Claude to balance two demands within one request. Once a draft is in hand, a further request can be devoted wholly to correcting it, for example by removing emojis or mentions of AI authorship, and Claude can give that job its full attention. This is the reasoning behind a dedicated revision step in a chaining workflow, the Claude API pattern of smaller sequential requests.